The CA file is ready, and the contractor wiring Claude to a garden center chain's stock lookup is waiting for the installer to register it. That isn't going to happen.

With MCP tunnels in Claude Enterprise, the tunnel stack (the software deployed for the tunnel) includes a setup component. That component creates and adds the certificate authority (CA) under only one of the three certificate options, the setup token.

The other two options, "your own CA" and "your own server certificate", split the job in two steps:

1. You create the CA.
2. An Owner, meaning someone with the Owner or Primary Owner role, adds it in claude.ai.

Since the contractor made this CA, the next move is to hand it to an Owner or Primary Owner at the chain. Because that person adds the CA, the stack needs a connect token but no setup token.